Picture a deployment with more than a hundred Agent Skills installed and a user request that only one of them fits. Claude has to single out that Skill, and it does so from a short text that each Skill supplies once. An author who explains the right occasions for use only deep in the Markdown instructions has put them in the wrong place, because the remainder of `SKILL.md` is meant for implementation details. The information Claude needs for choosing belongs in the frontmatter's single `description` field.